Devon runs a small engineering consultancy with freelancers in the United States, the United Kingdom and Germany. He uses one template stating that everything they create belongs to the firm automatically, and he asks his lawyer whether that works everywhere.

This is the work-for-hire question, one of the topics flagged in the jurisdiction note of the `/ip-clause-review` skill in Anthropic's claude-for-legal repository (ip-legal plugin). According to the skill, US work-for-hire doctrine is statutory (17 U.S.C. § 101) and applies only to enumerated categories for independent contractors. The UK implies assignment in the employment context but not always for contractors. Civil-law jurisdictions handle the matter differently again.

For consulting and work-for-hire documents, the skill also has Claude run an assignment gap check first, looking for present-tense wording such as "hereby assigns." Devon's lawyer verifies the draft memo and decides what to change.